**Claude for M365 storage in Office on the web**

Claude for M365 runs in a cross-origin frame when used in Office on the web, which leads browsers to classify its storage as third-party. Tracking prevention, policies that block third-party cookies, and similar controls partition or evict that storage. Since browsers evict third-party storage on their own schedule, treat chat history in Office on the web as temporary.